"We have two layers of protection, so a broad permission is fine," reasons the developer of a genealogy-record transcriber. She counts the file-hash check in her eval runner as one wall and the session allowlist as another, ahead of unattended `/claude-api hillclimb` rounds on her Claude-powered app.

Only one of them is a boundary. The eval scaffold's harness-integrity gate is a change detector layered on top of the allowlist. It makes the runner exit 2 when the hash of the runner, the lockfiles it covers and the `_state.json.harness_paths` files differs from the one last recorded with `--approve-harness`. It cannot stop an agent that can already write anywhere the user can.

The allowlist scope does that job. Whatever the allowed command executes runs under her standing approval, so the entry should be limited to the one runner command.